**Q: After the first CAISey question, where do later questions go? Claude for Financial Advisors plugin.**

They go in the same thread. A read of CAIS in Anthropic's Claude for Financial Advisors plugin asks CAISey, CAIS's assistant, through the `ask_caisey` tool, and its first question opens a new thread. The plugin's rules in `ask-caisey.md` tell Claude to send everything else the read asks in that thread, using the `session_id` that the opening answer returned. Two things can follow the opening question: the reply telling CAISey which household is meant, if CAISey asks, and one follow-up. Calls on a thread go one at a time, each sent only after the last one has answered.